# The four states of AI Query in the Zoom Meeting SDK for Windows

AI Query is the AI Companion feature that answers questions about a meeting's content. The partner-built Zoom plugin in the GitHub repository anthropics/knowledge-work-plugins includes an example for the Zoom Meeting SDK for Windows that shows how a C++ app follows the feature's state. The app writes a subclass of `IMeetingAICompanionQueryHelperEvent` and hands an instance of it to the query helper, an `IMeetingAICompanionQueryHelper`:

```cpp
AIQueryEventHandler queryHandler;
queryHelper->SetEvent(&queryHandler);
```

Four callbacks on that class describe the state. `onQueryStateNotSupported()` takes no argument and means that the meeting doesn't support AI query. `onQueryStateSupportedButDisabled` passes an `IMeetingEnableQueryHandler*`, and `onQueryStateEnabledButNotStarted` passes an `IMeetingStartQueryHandler*`. `onQueryStateStarted` passes an `IMeetingSendQueryHandler*` and signals that query is active, so questions can be sent.

The two middle states are where the example moves the feature forward. In the disabled state it calls `EnableQuery()`, and in the not-started state it calls `StartMeetingQuery()`. Each call sits behind the same two-part test: the handler pointer must be non-null, and `IsForRequest()` must return false.

```cpp
void onQueryStateSupportedButDisabled(
    IMeetingEnableQueryHandler* pHandler) override 
{
    if (pHandler && !pHandler->IsForRequest()) {
        pHandler->EnableQuery();
    }
}

void onQueryStateEnabledButNotStarted(
    IMeetingStartQueryHandler* pHandler) override 
{
    if (pHandler && !pHandler->IsForRequest()) {
        pHandler->StartMeetingQuery();
    }
}
```

A start can also fail, and a separate callback covers that case. `onFailedToStartQuery(bool bTimeout)` tells two causes apart with one flag: a true value means that the request timed out, and a false value means that it was declined.